You created a skill partway through a Claude Code session and it hasn't shown up. Normally it would, since additions, edits, and removals are picked up in the running session for three locations: the project `.claude/skills/`, `~/.claude/skills/`, and a `.claude/skills/` folder within a directory passed with `--add-dir`. Bare mode is the exception, because skill directories aren't watched there. The command for a new skill that is missing is `/reload-skills`.